**`--max-turns`, timeouts, and concurrency in the Claude Code GitHub Action**

`--max-turns` is a Claude Code CLI argument that limits iterations by capping conversation turns. In the Claude Code GitHub Action it goes in the `claude_args` input:

```yaml
- uses: anthropics/claude-code-action@v1
  with:
    anthropic_api_key: ${{ secrets.ANTHROPIC_API_KEY }}
    claude_args: "--max-turns 5"
```

Two GitHub-side controls complement it. Workflow-level timeouts guard against runaway jobs, and GitHub's concurrency controls restrict how many runs happen in parallel. Capping the work this way lowers both GitHub Actions minutes and API token cost.